**A Skip button for a slow second opinion**

A podcast-production app has an agent that asks another model for guidance on episode structure. Producers want to skip that wait, and the developer worries that cancelling would fail the whole turn.

It won't. In Claude Managed Agents (beta; advisor models are unavailable on Amazon Bedrock), the advisor is a model the primary thread consults mid-turn in a separate thread named `anthropic.advisor`. A consultation that fails or is interrupted never fails the agent's turn. The agent gets a generic notice that the consultation failed and continues.

The `user.interrupt` event has two scopes:

- **Session level:** sent during a consultation, it terminates the advisor thread and no advice is delivered.
- **Thread level:** sent with the advisor thread's `session_thread_id` (Java: `sessionThreadId`; PHP: `sessionThreadID`; C# and Go: `SessionThreadID`), it abandons only that consultation.

The Skip button should send the thread-level form.